**The risk attached to `write:claude_tag`**

The `write:claude_tag` scope lets an Enterprise Admin API key change the plugins of a Claude Tag Bundle, and its security risk is code execution. Once a plugin is added, its hooks and MCP servers run in the sessions that use the Bundle, which serves the Slack channels and workspaces it's attached to. The recommended safeguard is to limit who holds a key with this scope. It is used with the Claude Tag API, a beta feature that only Claude Enterprise organizations can use.